A Teams message, calendar change, or file write that Claude makes through the Microsoft 365 connector currently carries no tag marking it as the work of an agent. An email Claude sends does, through an attribution header that identifies it as agent-initiated. Separately, the volume of writes, sends, and recipients is capped for each user. The attribution header and these per-user rate limits are both among the built-in safeguards of the connector's write tools.